**Connect storage** is the restart point for an Enterprise Frontier Safeguards (beta) **Test setup** failure beginning "Another organization's External Storage", though not always the first step. If another Anthropic organization has used your AWS account, you can keep that account: verify that you deployed the file the dialog gives you for this Amazon S3 bucket, and retest. Restart with a new bucket name, with a key and roles of its own, if the retest fails or no other organization has used the account. Tell your Anthropic account team if the new bucket fails identically.